**What C# can call and listen to when using the Zoom Video SDK from WinForms**

A WinForms app built on the Zoom Video SDK initializes the SDK, joins a session and starts video. Three `bool`-returning wrapper methods cover those actions: `Initialize()`, `JoinSession(String^ name, String^ token, String^ user, String^ pw)` and `StartVideo()`. Session status arrives through `SessionStatusChanged`, typed `EventHandler<SessionStatusEventArgs^>^`. Video frames arrive through `PreviewVideoReceived` and `RemoteVideoReceived`, both typed `EventHandler<VideoFrameEventArgs^>^`. In the Zoom plugin's UI Integration Guide, all six members belong to the C++/CLI class `ZoomSDKManager`.